**Remembered model refusals in Claude Code on Amazon Bedrock**

A remembered refusal is a result that Claude Code keeps from its startup model checks, the step at launch where it confirms that your Amazon Bedrock account can use the models it plans to run. When those checks find a model the account can't invoke, Claude Code can hold on to that refusal on the same machine for up to a day. A re-enabled current default model doesn't require waiting out the full day: start Claude Code at least ten minutes after the last check and it uses the model again.